**Any downtime risk in the Helm fix for a bad tunnel domain? I'd like to patch the Secret, then look up the upgrade command.**

Reverse that order. On a Helm install of a Claude Enterprise MCP tunnel with a server certificate that setup issues, new pods can't start from the moment the stored domain is removed until setup passes.

Unless you use Argo CD, write out the `helm upgrade` command first, with `--set setup.force=true`, and don't run it yet. Then remove the stored domain:

```bash
kubectl -n mcp-tunnel patch secret mcp-tunnel -p '{"data":{"tunnel-domain":null}}'
```

Run the prepared upgrade immediately after the patch. With Argo CD, start a full sync with no `setup.force` at that same point. If your install has a name other than `mcp-tunnel`, substitute it throughout.